**How to plan a self-hosted sandbox for Claude Managed Agents**

Claude Managed Agents supports self-hosted sandboxes. Before building one, collect the names that the setup involves, grouped by the kind of thing each one is.

*Configuration.* A sandbox is made self-hosted through its config type:

```
config:{type:self_hosted}
```

The setup also involves `ANTHROPIC_ENVIRONMENT_KEY`.

*Code-level names.* Four identifiers come up when working in code: `EnvironmentWorker.run`, `EnvironmentWorker.handle_item`, `environments.work.poller(drain)` and `beta_agent_toolset`.

*Command line.* The `ant` CLI, Anthropic's command-line tool that exposes API resources as subcommands, has two worker commands for this feature:

```
ant beta:worker poll
ant beta:worker run
```

Both sit under the `beta:` prefix. Webhook-driven wake is a further part of the self-hosted design.

*Memory stores.* If the plan includes memory stores in the self-hosted sandbox, add three more names to the list: `ANTHROPIC_WORK_SECRET`, plus the settings `memory_sync_interval` and `memory_sync_deletions`.

*Security ownership.* Self-hosting places four responsibilities on the customer: hardening, egress, key custody and trust boundaries. Give each of the four an owner on your team while the plan is still on paper, since the feature treats them as yours.

A finished plan names the config type, lists `ANTHROPIC_ENVIRONMENT_KEY`, records which code-level names or CLI commands the team will work with, states whether memory stores are in scope, and assigns the four security areas.